A new clinical fellow, taking over as supervising attorney, hopes the setup interview will tell him how closely to review student work and will also train his students. In Anthropic's claude-for-legal legal-clinic plugin, the cold-start-interview skill does neither. It is the professor's one-time setup. Supervision style, meaning a formal review queue, configurable flags or a lighter-touch approach, is the professor's call, and the interview only asks which one and records the answer. Student onboarding belongs to a separate command. So the fellow runs the interview himself, makes the supervision choice on his own judgment, and has his students use the onboarding command:

```
/legal-clinic:cold-start-interview
/legal-clinic:ramp
```